**Does leaving a Claude tool call open add any storage on the API side, or does that depend on how I manage the conversation?**

It depends on whether you use a message thread. Async tools on the Messages API let your application answer a slow call with a "running" result and deliver the outcome later. Without a message thread, the feature adds no storage of its own. The API reads a call's state only from the conversation, and your application tracks which calls are running.

A message thread changes this. Threads aren't eligible for zero data retention (ZDR), so the thread's own retention applies to the whole conversation, and calls that are still running are included. Off a thread, async tools are ZDR eligible, though restrictions apply to Covered Models.